How happy engineers are with Claude Code, how much time they feel they save, how confident they are in its output and what friction they meet are measured by asking them: a short survey before and after rollout, then continuing check-ins. Identifying power users, retention and depth of use works differently, since activated-user counts and daily and weekly usage are derived entirely from Claude Code's OpenTelemetry data. Anthropic calls these satisfaction metrics and adoption and usage metrics respectively, and places both under the prove lever of its framework for Claude Code on Google Cloud.